**We group alerts by message text only. Are we merging different failures?**

One bucket from our Claude Managed Agents `limited` cloud sandboxes holds everything starting `Requests sent from a sandbox with restricted network access are not allowed to use this endpoint.`

**Answer:** You are, so add the HTTP status to the grouping key. In Managed Agents (beta) that opening sentence is shared by two cases. With status 403, the request was creating or updating a vault or vault credential. With status 400, it was one of the other calls that the Claude API restricts with a 400 and that has no more specific message. The status helps you locate the offending call in your sandbox code; the fix is identical for both, which is to move the call out of the sandbox.